The reconciliation skill in Anthropic's finance plugin, which helps compare general ledger balances with subledgers, bank statements or third-party data, lists eight best practices. In order, they are timeliness, completeness, documentation, segregation, follow-through, root cause analysis, standardization and retention. The skill notes that it assists with reconciliation workflows but does not provide financial advice, and that qualified financial professionals should review all reconciliations before sign-off.